**The optional handshake alternative in SEP-2575**

The optional handshake was an alternative weighed in SEP-2575, the Final Model Context Protocol (MCP) proposal created 2025-06-18. A client could have either performed the stateful initialization handshake to establish a persistent session or skipped it and sent self-contained requests. The authors rejected it. Two parallel interaction models would force servers and clients to build, test and maintain two separate logic paths, enlarging the surface area for bugs. It would also violate the principle of having one clear, obvious way to perform a core function. SEP-2575 is a historical record; the current MCP specification is authoritative.